"Restart whatever runs `mcp-proxy`," says the on-call runbook at a ticketing startup. After the team stood up a replacement tunnel for its Claude connectors, the developer on duty searched the new install for that name and found nothing.

The proxy image of MCP tunnels in Claude Enterprise has a different name depending on the version:

| Version | Proxy image |
| --- | --- |
| Research preview, chart 2 | `mcp-proxy` |
| Current release | `tunnel-gateway` |

The new install runs the current release, so its proxy image is `tunnel-gateway`, and the runbook needs that name. The old entry stays useful only while the research preview install is still running beside it. During such a replacement the new install uses the name `mcp-tunnel-3`, so the developer also labels each runbook command with the install that it targets. A removal command that names `mcp-tunnel-3` acts on the new install.